A freelance video editor has a product shot, a creator photo and a location photo, and she wants to see what the command for one vertical 12-second clip looks like.

The QuickDesign CLI skill shows Claude this call for Seedance 2.0 R2V, the reference-to-video model:

```bash
quickdesign video generate --provider seedance \
  --reference-image product.jpg \
  --reference-image avatar.jpg \
  --reference-image scene.jpg \
  --aspect-ratio 9:16 --duration 12 --resolution 1080p \
  -p '@Image2 in @Image3, holds @Image1 toward camera. She says: "..." No music score. No subtitles or on-screen text.' \
  -o seg1.mp4 --wait
```

Each photo gets a separate `--reference-image` flag. In the prompt, `@Image1` is the product, `@Image2` the avatar and `@Image3` the scene, so the prose covers only the action and the quoted speech. The last two sentences of the prompt suppress the music bed and burned-in subtitles, and the output file is `seg1.mp4`.